**Q: A friend told me Claude for Small Business writes a proposal from a voice memo and sends it straight to the client before you've seen it. Is that true?**

Only the first half is true. The `/proposal-builder` workflow in Anthropic's Claude for Small Business does start from a voice memo, and it can also start from attached photos, an RFP (request for proposal), or a call transcript that you pull in. From that material Claude produces a branded proposal priced from your past jobs.

The proposal then waits for your edits. It goes out for signature once you approve it. In Anthropic's example, an owner records a two-minute memo after walking a job site and finds the proposal ready to edit on getting back to the office.